# Questions and answers: Claude Code beyond writing features

**I don't write application code. Is the Claude Code prompt library relevant to me?**
Its copy-paste prompts are tagged by role as well as by task, and it is intended for trying new ways of working or for getting unstuck at the start. Treat each entry as a starting point, and put in your own file names and numbers before sending it.

**Can a product manager ask how a feature works?**
Yes. One example is `I am a PM. walk me through what happens when a user clicks Export to PDF, from the UI down to the result`. You can also ask for an explanation of a file to be written as an HTML page with a diagram and opened in your browser.

**Can meeting notes become tickets?**
They can, provided your issue tracker has been added as an MCP server or a claude.ai connector. Then send:

```
read @meeting-notes.md and write up the action items, then create a ticket in our issue tracker for each one, with acceptance criteria
```

**How do I get a document that resembles our earlier ones?**
Tell Claude Code to read the past documents in a folder to learn their structure and voice, then to draft a new one. Engineers use the same approach when they ask it to study an existing webhook handler before building another the same way, or to add JSDoc comments in the style a file already uses.

**I handle infrastructure. What can be checked before I apply a change?**
Paste your Terraform plan output in first, then ask what it is going to do and whether anything in it will cause problems. For edits that aren't committed yet, use `review my uncommitted changes and flag anything that looks risky before I commit`.